The moment that fixes a Claude Code conversation's system prompt is its first request. Text given on the command line to replace the prompt (`--system-prompt`, `--system-prompt-file`) or to extend it (`--append-system-prompt`, `--append-system-prompt-file`) is folded in at that point, and the finished prompt is saved with the session instead of being rebuilt for each turn. This build-once behavior is called recording, and it matches the default `on` value of the `--system-prompt-snapshot` flag. Starting in bare mode outside a cloud session leaves recording off unless that flag is explicitly set to `on`.